**Briefing: using subagents while building an MCP server evaluation**

*Subject.* The mcp-builder skill in Anthropic's anthropics/skills repository includes an MCP Server Evaluation Guide, which explains how to write questions that test whether an LLM can work effectively with an MCP server's tools. Two steps of its question-writing process call for splitting the work among subagents, and each step limits what those subagents may do.

*Step 1, Documentation Inspection.* The job is to read the documentation of the API that the server targets and learn its endpoints and functionality, going to the web for more information if ambiguity exists. The guide says to parallelize this step "AS MUCH AS POSSIBLE". Each subagent is confined to examining documentation on the file system or on the web.

*Step 4, Read-Only Content Inspection.* Here the server's tools come into use. The goal is to identify specific content, for example users, channels, messages, projects and tasks, around which realistic questions can be written. Individual subagents pursue independent explorations in parallel. Each one is limited to read-only, non-destructive and idempotent operations, and no tool that modifies state should be called.

*Context risk in step 4.* The guide warns that some tools may return so much data that the explorer runs out of context. It prescribes three precautions:

- Keep exploratory tool calls incremental, small and targeted.
- Use the `limit` parameter in all tool call requests, so that fewer than 10 results come back.
- Use pagination.

*Difference between the steps.* A step 1 subagent handles only documentation, while a step 4 subagent calls the server's tools under the read-only and result-size limits above.